Trying to list recently touched cloud sessions, a developer at a piano-rental business gets a new error with each edit. A "changed since" date alone fails. Sorting by change time alone fails. Adding an employee filter to the pair fails again.

All three are 400 `invalid_request_error` responses from Claude's Compliance API at `GET /v1/compliance/apps/sessions/remote`, which lists remote sessions (those run in the cloud). The sort and the lower bound depend on each other: `order_by=updated_at` needs `updated_at.gte` or `updated_at.gt`, and those filters need `order_by=updated_at`. The one other filter allowed alongside them is `organization_ids[]`.

```text
GET /v1/compliance/apps/sessions/remote?order_by=updated_at&updated_at.gt={timestamp}&organization_ids[]={organization_id}
```

The first-page timestamp must fall within the last 30 days. An end date cannot be added, because `updated_at.lt` and `updated_at.lte` are not available.